**Q: I've used static analyzers for years, and the same input always gives the same output. Claude Security gave different results on identical code. Is that a bug?**

That is intended behavior. Claude Security scans are stochastic by design, so two scans of the same code can return different results.

A traditional static analyzer applies fixed pattern matches, which is why its output repeats. Claude Security, which is in beta for Enterprise plans, works differently: an agent reasons over the context of the code and adapts its analysis on each run. This adaptive approach provides the depth needed to catch logic-level vulnerabilities, and variation between runs comes with it.